**`ContentBlockParams` as a method-name fragment in the Claude API Java SDK v3**

`ContentBlockParams` is the fragment that appears in block-related method names on the message content class, `MessageContentParam`, in Java SDK v3 (API version `2026-10-21`). It replaces `BlockParams` in non-beta names and `BetaContentBlockParams` in beta names. Five v2 methods are affected: `ofBlockParams`, `blockParams()`, `isBlockParams()`, `asBlockParams()`, and `visitBlockParams` on the visitor. Applying the substitution to `asBlockParams()`, for example, yields `asContentBlockParams()`.